After upgrading Claude Code, a site reliability engineer sees his shell-command guard firing for Monitor commands as well. He also finds that approving one of those commands from the guard is not possible.

His guard is a Claude Agent SDK hook, a callback that runs on an agent event, registered in TypeScript with a `'Bash'` matcher:

```typescript
const options: Options = {
  hooks: {
    PreToolUse: [{ matcher: "Bash", hooks: [shellGuard] }]
  }
};
```

With a `'Bash'` matcher, callbacks such as his `shellGuard` run for Bash commands. On Claude Code v2.1.314 or later, they also run for Monitor commands on two events: `PreToolUse`, which fires on a tool call request, and `PermissionRequest`, which fires when a tool call needs a permission decision. For Monitor commands the callbacks can deny but not approve. His guard can therefore stop a Monitor command, but he should not rely on it to grant one.